**Web tools: what each provider delivers**

The web tools of self-hosted Claude Managed Agents, `web_search` and `web_fetch`, must first be turned on. After that, availability follows the server's inference provider:

| Provider | `web_search` | `web_fetch` |
| --- | --- | --- |
| `anthropic` | Yes | Yes |
| `foundry` | Yes | Yes |
| `gateway`, `anthropic-messages` format | Yes | Yes |
| `vertex` | Yes | No |
| `bedrock` | No | No |
| `gateway`, other formats | No | No |

Where the table says No, the agent runs without that tool. Nothing fails, and the tool remains listed in the agent's definition.